**Troubleshooting: slow tool loops and invalidated thinking on Claude Fable 5.1**

**Symptom: a coding agent gives good answers but takes many turns, each with one tool call.** Claude Fable 5.1 might call independent tools singly when the task only implies them. The answers are as good as with parallel calls, but each surplus turn uses more tokens, another round trip and more elapsed time. Add this reminder whenever tool results go back: "First privately list what you need next; then request every item that doesn't depend on another's result in this one response."

**Symptom: the harness cannot send the beta header.** One way to deliver the reminder is a turn-scoped system message (`role: "system"`, `clear_at: "next_user_message"`), which needs the `mid-conversation-system-clear-at-2026-08-21` beta. Lacking it, build the user message from the `tool_result` blocks and add the sentence as a text block behind them in that same message.

**Symptom: thinking blocks become invalid after reminders were added.** Check whether the code deletes or rewords older turn-scoped copies. Either action edits earlier turns and invalidates the thinking blocks that follow. Add a new copy per turn and keep the old ones as they are. They remain in the array, yet after the API clears them the model cannot see them and no input tokens are charged for them.

**Symptom: it is unclear how to return several results, one of them a failure.** Answer each `tool_use` block with its own `tool_result` and send the whole set in one user message. A failed call is flagged like this in Python, where `block` is the `tool_use` block and `path` is the file it requested:

```python
{
    "type": "tool_result",
    "tool_use_id": block.id,
    "content": f"File not found: {path}",
    "is_error": True,
}
```